A reviewer who looks only at the diff would not have the implementation plan open, and so could miss a panel that fetches on every render when the plan requires caching. Claude's PR review can catch this kind of mismatch through its compliance pass, which reads the `plan.md` committed in the repository. The result shows up in the review's check run, where every entry gives the issue, its file and line, and a severity of either Important or Nit.